**I heard there's a Claude-based chatbot for nannies and house cleaners called Ask Aya. Is it just an English-language bot that answers on its own?**

Ask Aya does more than that. It is the AI support tool of the National Domestic Workers Alliance (NDWA), built on Claude, and domestic workers can get help from it in either English or Spanish at any hour. It also doesn't handle everything alone: for high-stakes questions, a built-in handoff connects the worker with a trusted human expert. Anthropic's case study lists NDWA as a small organization in North America, files it under the Beneficial Deployments category, and names Claude for Nonprofits as the product it uses.